A US publisher commissions cover art from an illustrator in Montreal. Its lawyer has heard that creators abroad may keep certain personal rights in their work even after a transfer, and he wants to know whether the contract should address that.

These are moral rights, such as paternity and integrity. The `ip-clause-review` skill in the `ip-legal` plugin of Anthropic's claude-for-legal repository notes that EU member states, Canada and many other jurisdictions recognize them, while the US recognizes a narrow version for visual art. The skill therefore says a waiver or non-assertion covenant matters when an agreement is governed by a moral-rights jurisdiction or has counterparties in one. A counterparty in Canada meets that second condition.

Running `/ip-legal:ip-clause-review` on the commission agreement has Claude look for the waiver. A missing moral rights waiver in a moral rights jurisdiction is listed as 🟠 High on the skill's severity scale.